**What principles does Anthropic's canvas-design skill want a design philosophy to follow?**

The canvas-design skill, in Anthropic's anthropics/skills GitHub repository, lists six essential principles: visual philosophy, minimal text, spatial expression, artistic freedom, pure design and expert craftsmanship. They apply to the skill's first step, in which Claude writes a design philosophy, a kind of manifesto for an aesthetic movement, before making any artwork. The list appears in the skill's `SKILL.md` under the heading "ESSENTIAL PRINCIPLES". In the second step, Claude expresses that philosophy on a canvas as a .pdf or .png file.